**`/status` and `claude daemon status` for launcher problems**

`/status` in Claude Code has a Self-exec entry that displays the resolved launch command. It also warns when the running background service, the process that hosts background sessions, doesn't match that command. This makes `/status` a diagnostic for trouble with a launcher set through the environment variable `CLAUDE_CODE_PROCESS_WRAPPER`. The alternative check runs from a shell:

```bash
claude daemon status
```